**When the Claude Tag access toggle is missing**

An Owner opening the **Access** group in Claude Tag's Slack settings may find no on/off toggle there. This happens when the saved setting corresponds to neither on nor off, as with a Team organization that kept role restrictions from a past Enterprise plan, or an Enterprise organization that selected the deprecated **Open to any organization member** option. What appears instead is the older three-option **Members** dropdown. Picking a setting that matches one of the toggle's two states brings in the toggle, and the deprecated choice disappears.